Priya runs marketing for a small outdoor-gear shop. She pays for an SEO research tool and wants Claude's help with the research work in it, but she does not want anything that edits her account or her projects.

Ahrefs Skills - Automations.app matches that need. It is a plugin listed in the Claude marketplace on claude.com, and it provides twelve Agent Skills for Ahrefs SEO research. All twelve are read-only. The listing says they cover Site Explorer, Keywords Explorer, Site Audit, Rank Tracker, backlink analysis, content gaps, and reporting.

To get it, Priya opens the plugin's marketplace page at `https://claude.com/marketplace/plugins/ahrefs-skills-automations-app` and selects "Add to Claude", which opens in a new tab. Skills named in the listing include `ahrefs-keyword-research`, `ahrefs-backlink-audit` and `ahrefs-content-gap`.